**Q: Last time I evaluated ClaudeForFoundationModels it was at 0.1.4, and my notes say it has no server-side fallbacks. Is that still accurate?**

Your notes are out of date. Server-side fallbacks were added to ClaudeForFoundationModels (the anthropics/ClaudeForFoundationModels repository) in version 0.2.0, released on 2026-09-09. The version you evaluated, 0.1.4, was released on 2026-07-24 and predates the feature.

Since you would be moving up from 0.1.4, account for the breaking change in 0.2.0: that release adopted Xcode 27 beta 5 and began replaying assistant turns as the API sent them. Its other features were the models `claude-fable-5` and `claude-fable-5-1` and attribution of requests to a user profile.